**The notice on Claude Desktop home**

**Claude Desktop home**, a setting in the Claude for Government Admin Console, gained a notice in release 2026.11.05.1. The notice said that from November 10, 2026, on Claude Desktop 4.29.0 or later, turning off **Chat in Claude Desktop** or **Advanced file analysis in Chat** has no effect for members who have Cowork.